**Removing a retired tool from an ongoing Claude conversation**

An order-lookup tool gets retired while a customer chat is still running on a message thread (beta), where the Claude API holds the history server-side. Sending the next turn with a shorter `tools` list fails, because the SDK thread helper rejects changed `tools` or `system` as soon as one reply exists. The conversation has to move to another thread. One route builds it from the current helper's `params`. The other is `fork`, followed by `update` while the fork has sent nothing yet. On Claude Sonnet 5.6 and several other models, old thinking blocks can make the move fail with a 400.